**What does the investigation-query skill in Anthropic's employment-legal plugin actually do?**

It answers questions against an open investigation log. The skill belongs to the Employment Counsel Plugin (employment-legal) in Anthropic's claude-for-legal GitHub repository, and it covers four kinds of question about the record: what witnesses said, where their accounts conflict, what gaps exist, and what the strongest evidence is on each issue. As with every output of the Employment Counsel Plugin, its answers are drafts for attorney review and not legal conclusions, so a lawyer still reviews, verifies and decides.